**After the vector search finds a match, do I send Claude the embedding numbers so it knows what to look at?**

No, you send text. In a retrieval-augmented generation (RAG) pipeline, embeddings are used to find the most relevant chunk of your documents. The final prompt then combines two things: the user's question and the text of that retrieved chunk.

Suppose a user asks, "How many bugs did engineers fix this year?" and the search returns the software engineering section of a company document. You build a prompt that contains both the question and that section, then send it to Claude. With the relevant context in the prompt, Claude can give an informed answer based on the specific information in your knowledge base.